**My user just finished Slack's OAuth flow and I have their tokens. I'm new to Claude Managed Agents: what shape does the Ruby SDK want them in?**

Build an `auth` hash of type `"mcp_oauth"` and store it as a credential in a vault, the Managed Agents store for MCP server credentials. Besides `type`, the hash has `mcp_server_url` (the MCP server the credential is for), `access_token`, `expires_at` as a timestamp string, and a nested `refresh` hash with the token refresh details.

```ruby
auth = {
  type: "mcp_oauth",
  mcp_server_url: "https://mcp.slack.com/mcp",
  access_token: "xoxp-...",
  expires_at: "2026-04-15T00:00:00Z",
  refresh: {
    token_endpoint: "https://slack.com/api/oauth.v2.access",
    client_id: "1234567890.0987654321",
    scope: "channels:read chat:write",
    refresh_token: "xoxe-1-...",
    token_endpoint_auth: {type: "client_secret_post", client_secret: "abc123..."}
  }
}

client.beta.vaults.credentials.create(vault.id, display_name: "Alice's Slack", auth: auth)
```

That final call is in the SDK's beta namespace and takes an existing vault's ID first.